**Early for some customers, over for others**

One customer is refused while their discounted bill is still under the monthly amount they chose. Another sees a total that ended higher than their amount. The first case arises because token costs and web search fees are tallied at list prices, ignoring negotiated discounts. The second arises because the crossing request is still served and running requests finish, which adds more when many run together. Both are normal for an app's spend cap in Linked billing, a Claude Platform beta feature.